# Code review: filtering a memory store by path

A teammate submitted a shell script that calls List Memories, the beta Claude API endpoint that lists the text documents (memories) in a memory store. The goal was to list both `/notes/todo.md` and `/notes-archive/todo.md` with one filter.

```bash
curl "https://api.anthropic.com/v1/memory_stores/$MEMORY_STORE_ID/memories?path_prefix=/notes" \
    -H 'anthropic-version: 2026-10-21' \
    -H 'anthropic-beta: agent-memory-2026-07-22' \
    -H "Authorization: Bearer $ANTHROPIC_API_KEY"
```

**Approved: URL and headers.** The host `api.anthropic.com`, version `2026-10-21`, beta flag `agent-memory-2026-07-22` and the bearer API key are the right shape for the Claude API.

**Change needed: the prefix has no trailing slash.** A `path_prefix` value must end with `/`, so `/notes` has to become `/notes/`.

**Change needed: one prefix will not reach both directories.** Prefixes match whole path segments. With `/notes/`, the call returns `/notes/todo.md` but not `/notes-archive/todo.md`. Make a second call with `path_prefix=/notes-archive/`, or omit `path_prefix` to list the whole store and filter the paths in the script.

**Keep in mind for future prefixes.** The `path_prefix` value appears in request URLs. It must not contain secrets or personally identifiable information, which matters if the script ever assembles the prefix from variables.

The revised version loops over both directories:

```bash
for prefix in /notes/ /notes-archive/; do
  curl "https://api.anthropic.com/v1/memory_stores/$MEMORY_STORE_ID/memories?path_prefix=$prefix" \
      -H 'anthropic-version: 2026-10-21' \
      -H 'anthropic-beta: agent-memory-2026-07-22' \
      -H "Authorization: Bearer $ANTHROPIC_API_KEY"
done
```

**Follow-up.** Each call fetches only the first page. The script should resend the response's `next_page` value as `page` until `next_page` is `null`.